An English text transcript that stays in English, with no automatic language switching, is what the Zoom plugin's RTMS lifecycle guide (in anthropics/knowledge-work-plugins) requests in its example media handshake. English is selected with `src_language: 9` and the TEXT content type with `content_type: 5`. The setting that fixes the language is `enable_lid`, given the value false. All three belong to the `transcript` entry of the handshake's `media_params` object.

```javascript
src_language: 9,          // English
enable_lid: false         // Fixed language, no auto-switch
```